**Doesn't the Zoom plugin's React `LiveTranscription` component always pin the interim captions below all the finished ones?**

No. The component, part of the Zoom plugin's live transcription example for the Zoom Video SDK for Web, does spread the final captions first and the interim (still updating) ones second, but it then sorts the whole combined list by `timestamp` in ascending order:

```typescript
const allTranscriptions = [
  ...transcriptions,
  ...Array.from(interimMap.values()),
].sort((a, b) => a.timestamp - b.timestamp);
```

Here `transcriptions` is the state array of final entries and `interimMap` is the `Map` of interim ones. After sorting, an interim caption with an earlier timestamp appears above a final caption with a later one.